Volunteers at a community garden reserve plots by chatting with a bot, and the developer's README has one line about the Claude call: "Everything is kept for a day." The bot's `reserve_plot` function has its arguments enforced against a schema.

That line merges two separate rules of strict tool use (`strict: true` on a tool definition). The first covers tool schemas, which are cached temporarily, for up to 24 hours since last use. The second covers prompts and responses, which are not retained beyond the API response. The second rule has exceptions: retention can occur when a model's own data retention requirements apply, or where it is needed to comply with law or combat misuse. An accurate README gives the `reserve_plot` schema the 24-hour figure and describes the volunteers' messages under the second rule, exceptions included.